Before calling Claude in Amazon Bedrock (the `bedrock-mantle` endpoint) through the client SDK, add the Bedrock-specific package or module for your language. A Python project runs `pip install -U "anthropic[bedrock]"`, which names the `bedrock` extra. TypeScript has a dedicated npm package, added with `npm install @anthropic-ai/bedrock-sdk`. In C#, the command is `dotnet add package Anthropic.Bedrock`. Go code fetches its Bedrock support with `go get github.com/anthropics/anthropic-sdk-go/v2/bedrock`.